Models in the Claude Desktop Code tab's model menu could be greyed out by an `availableModels` list in a Claude Code settings file. For third-party (3P) deployments, v5.11492.0 ended that effect on 2026-11-12 for both managed and unmanaged settings files, except where a policy helper is named in Claude Code's managed settings. The change applies only when the deployment sets `inferenceModels`.